Treating `a.lee+work@example.com` and `alee@example.com` as one address is the kind of loose match that could give a user access to somebody else's account. Sign in with Claude, in beta, counts those two as different: dots stay, text after a `+` stays, only A to Z are lowercased, and the addresses must then match in full. `A.Lee@example.com` and `a.lee@example.com` do match. An authentication library may link accounts by address only if it follows all of these email comparison rules, so check its behavior before enabling that.